**Q: I have a federation rule for my Claude Platform MCP tunnel. What values does the setup container need so that it can authenticate?**

With programmatic access through Workload Identity Federation, give the setup component three environment variables. Two are identifiers (substitute your own):

```bash
export ANTHROPIC_FEDERATION_RULE_ID=fdrl_...
export ANTHROPIC_ORGANIZATION_ID=00000000-0000-0000-0000-000000000000
```

The third, `ANTHROPIC_IDENTITY_TOKEN`, holds an OIDC JWT issued by the host's identity provider. Your provider's Workload Identity Federation guide covers registering the issuer, setting the rule's subject and minting the token.

Check the audience carefully: the value on the federation rule has to match the one you request when minting the JWT. MCP tunnels are in research preview on Claude Platform.